# How to enable threshold compaction for a tool-using conversation

These steps apply to the Claude Messages API with the Python SDK. Threshold compaction is a beta feature that has the API write a summary of older context, returned as a `compaction` block, when the conversation reaches a token threshold.

**1. Opt in.** Compaction stays off in the Messages API until the request carries a `compact_20260112` edit inside `context_management.edits`. Pass the beta name in `betas` as well.

```python
import anthropic

client = anthropic.Anthropic()
messages = [{"role": "user", "content": "Help me build a Python web scraper"}]

response = client.beta.messages.create(
    betas=["compact-2026-01-12"],
    model="claude-opus-5-6",
    max_tokens=16000,
    messages=messages,
    context_management={
        "edits": [
            {
                "type": "compact_20260112",
                "trigger": {"type": "input_tokens", "value": 100000},
            }
        ]
    },
)
messages.append({"role": "assistant", "content": response.content})
```

The call above compacts at 100,000 input tokens. Its `max_tokens` value also caps the summary, so leave room for a long one.

**2. Prepare for tools.** Once `tools` are defined on the request, a tool call can occasionally take the place of the summary, leaving the block with `content: null`. Head this off by giving compaction an `instructions` prompt that explicitly forbids tool calls:

```text
Summarize the transcript inside <summary></summary> tags. Include relevant information in the summary for continuing the task in the next context window. Do not call any tools while writing this summary; respond with text only.
```

The last sentence of that prompt is the part that addresses the failure.

**3. Check whether you are using a message thread.** Step 2 isn't available there. Threads don't take `instructions`, so a custom no-tools summarization prompt can't be set through that parameter.